**The `coordinator` type replaces the multiagent block on update**

`coordinator` is one of the types that an agent's `multiagent` block can have in Claude Managed Agents (beta, header `managed-agents-2026-04-01`). The block configures how the agent hands work to other agents. If the stored block uses `coordinator`, or if the update does, the update replaces the stored block as a whole and nothing is merged. Settings that the update omits take their defaults. One side using `coordinator` is enough to trigger the replacement.